A customer-support bot for a bike-sharing app fetches its identity token once at startup and saves it to a file. Exchanging that token for Claude API access works at first, but a few minutes later the saved copy has expired.

The bot uses Workload Identity Federation with SPIRE, the open-source SPIFFE reference implementation. SPIRE's built-in default lifetime for a JWT-SVID, the signed token that proves a workload's identity, is 5 minutes. That is short enough to require continuous rotation, so a one-time fetch cannot serve a long-running process.

The spiffe-helper utility handles the rotation. It connects to the SPIRE Agent socket, fetches a JWT-SVID for the audience `https://api.anthropic.com`, writes it to a file, and refetches it before expiry. Lengthening `default_jwt_svid_ttl` has a ceiling, because Anthropic rejects tokens whose lifetime exceeds the federation issuer's maximum, 1 hour by default.